The technical lead of a yoga app wants students to see a sharp picture of the instructor while a pose-analysis model works on smaller frames in the background. The Zoom Video SDK raw capture guide in the partner-built Zoom plugin (anthropics/knowledge-work-plugins) suggests this split as a performance tip. AI processing subscribes to the raw data pipe at a lower resolution, 360p, and the display runs at a higher resolution, 720p, through the Canvas API, the SDK's rendering route that the guide calls easier. By the guide's figures, a 360p frame is 345,600 bytes and a 720p frame is 1,382,400 bytes.

```cpp
pipe->subscribe(ZoomVideoSDKResolution_360P, aiDelegate);
user->GetVideoCanvas()->subscribeWithView(hwnd, aspect, ZoomVideoSDKResolution_720P);
```

Here `pipe` comes from the user's `GetVideoPipe()`, and `aiDelegate` is the delegate that receives the raw frames for analysis.